A subdirectory `CLAUDE.md` holds instructions that Claude Code loads on demand, not at session start. Because of this timing, its instructions can seem ignored, and the file doesn't appear in the `/context` breakdown of what occupies the context window. To load a subdirectory's `CLAUDE.md`, ask Claude to read another file in that same subdirectory.